**Q: My understanding is that a payroll accrual only needs wages and bonuses, and employer taxes can be left out. Is that what the journal-entry-prep skill in Anthropic's finance plugin advises?**

No. The journal-entry-prep skill, in the Finance & Accounting plugin of anthropics/knowledge-work-plugins, says to include employer-side taxes and benefits, and it names FICA, FUTA, health and 401k match. Its other payroll considerations address how amounts are set. The salary accrual is calculated from working days in the period versus the pay period. Bonus accruals should reflect plan terms, meaning target amounts, performance metrics and payout timing. A liability for paid time off (PTO) or vacation should be tracked if policy or jurisdiction requires it.